Arrows point the wrong way in a film crew's scheduling console. It shows a lead agent talking to a locations agent and a casting agent, and the developer assumed that "sent" always means the lead spoke.

In a multiagent session of Claude Managed Agents (beta, header `managed-agents-2026-04-01`), direction is relative to the thread whose stream carries the event:

- `agent.thread_message_sent`: this thread sent a message to another thread.
- `agent.thread_message_received`: a message from another thread arrived on this thread.

The lead's view is the primary thread, which belongs to the agent that the session runs. There, "sent" means that agent gave another agent a task or follow-up message, and "received" means another agent sent it a report or question. On the locations agent's thread, "sent" marks that thread's own outgoing message. The console has to note which stream an event came from before drawing the arrow.